The dcf-model skill in Anthropic's financial-services repository says operating expenses in a discounted cash flow (DCF) model must be projected from revenue and not from gross profit. It illustrates the point with sales and marketing (S&M) expense:

```
S&M: =E33*0.15    // E33 = Gross Profit (WRONG)
S&M: =E29*0.15    // E29 = Revenue (CORRECT)
```

The skill's reasoning is that operating expenses scale with revenue. Using gross profit as the base produces an unrealistic margin progression and does not match how businesses actually operate.